**We run the self-hosted Agent Proxy in Kubernetes. I'd like to ship our request hook through a ConfigMap; is that a supported setup?**

Yes, a ConfigMap mount is the Kubernetes way to install the request hook, the executable named `request` that can block or answer requests. The setup has three parts:

- Add `SELF_HOSTED_AGENT_PROXY_HOOKS_DIR` to the pod spec's `env`, naming the hooks folder.
- Make that folder in the image.
- Mount the hook into the folder as the one file `request`, from a ConfigMap marked `immutable: true`, using `subPath: request` and `defaultMode: 0755`.

The mode matters because the self-hosted Agent Proxy refuses to start if `request` isn't a regular file with an execute bit.